# Briefing: what an mcp-builder evaluation report tells a server author

**Subject.** The mcp-builder skill, published in Anthropic's anthropics/skills GitHub repository, includes `scripts/evaluation.py`. The script has an agent, a Claude model working with an MCP server's tools, attempt each question in an XML evaluation file, and it then produces a report in two parts.

**Summary statistics.** Four figures describe the whole run. Accuracy is given as correct answers over total questions. The others are the average task duration, the average number of tool calls per task, and the total number of tool calls.

**Per-task results.** Each task has its own entry. It shows the prompt with the expected response, the response the agent actually gave, and a ✅ or ❌ for whether that answer was correct. It also records duration and tool call details, the agent's summary of its approach, and the agent's feedback on the tools.

**Why it is read.** The skill's evaluation guide treats the review as input to the next revision of the server. The author sees which questions passed or failed, reads the tool feedback, picks out areas for improvement, and iterates on the server's design.

**If accuracy is low.** When many evaluations fail, the guide recommends five checks:

1. Go through the agent's feedback task by task.
2. Check that the tool descriptions are clear and comprehensive.
3. Verify that input parameters are well documented.
4. Consider whether the tools return too much data or too little.
5. Ensure that error messages are actionable.